**Q: Two releases of the Anthropic TypeScript SDK mention "delta streaming" for Managed Agents. Which one added what?**

They cover different things. Version 0.109.0 of the Anthropic TypeScript SDK (2026-06-30) added event delta streaming for Claude Managed Agents, and version 0.113.0 (2026-07-22) added threads delta streaming.

Each release carried other Managed Agents features too. Alongside event delta streaming, 0.109.0 brought agent overrides, reverse pagination, vault credential injection scoping, and agent and deployment webhook events. Alongside threads delta streaming, 0.113.0 brought model effort and initial session events. A project that needs both kinds of delta streaming should run 0.113.0 or later.